**Node.js 22.23.4+, 24.22.1+ or 26.12.1+: what needs these versions**

Before testing a Model Context Protocol (MCP) server with `npx @modelcontextprotocol/inspector`, check the machine's Node.js version against three accepted minimums: 22.23.4+, 24.22.1+ and 26.12.1+. Meeting one of them is the stated requirement. The tool itself does not have to be installed first, since `npx` runs it directly. These version numbers are the requirement of the MCP Inspector, the reference testing and debugging tool for MCP servers.